# Pairing session: reaching an older Claude model on Amazon Bedrock

*Two engineers need to test Claude Sonnet 4.5, a deprecated model, on Amazon Bedrock's `bedrock-runtime` endpoint.*

**Imani:** What's the exact base model ID?

**Theo:** Boto3, the AWS SDK for Python, can print the base ID of every Claude model on Bedrock.

```python
import boto3

bedrock = boto3.client(service_name="bedrock")
response = bedrock.list_foundation_models(byProvider="anthropic")
for summary in response["modelSummaries"]:
    print(summary["modelId"])
```

Ours is `anthropic.claude-sonnet-4-5-20250929-v1:0`. To call it we want the inference profile ID, which adds a routing prefix such as `global.` in front.

**Imani:** Can I use the `ant` CLI with its defaults?

**Theo:** Not for this model. `ant` sends API version `2026-10-21` by default, and models numbered 4.6 or lower don't support that version on Bedrock. You'd pass a request body on stdin with `anthropic_version` set to `bedrock-2023-05-31`.

**Imani:** With cURL I write the body myself anyway, so the version is already there.

```bash
eval "$(aws configure export-credentials --format env)"

curl https://bedrock-runtime.us-west-2.amazonaws.com/model/global.anthropic.claude-sonnet-4-5-20250929-v1:0/invoke \
  --aws-sigv4 "aws:amz:us-west-2:bedrock" \
  -u "$AWS_ACCESS_KEY_ID:$AWS_SECRET_ACCESS_KEY" \
  -H "x-amz-security-token: $AWS_SESSION_TOKEN" \
  -H "content-type: application/json" \
  -d '{
    "anthropic_version": "bedrock-2023-05-31",
    "max_tokens": 1024,
    "messages": [{"role": "user", "content": "Hello, world"}]
  }'
```

**Theo:** Right. The profile ID lives in the path, and the body holds `anthropic_version`, `max_tokens` and `messages`. Check your cURL version first, though. That ID ends in `:0`, and an ID with a colon calls for cURL 8.9.0 or later, which signs that path correctly.

**Imani:** And the `eval` line?

**Theo:** It fills the three AWS variables from your AWS CLI configuration, and cURL signs with them.